Priya maintains a small open-source coding agent and has just added support for one of the optional add-ons to the Model Context Protocol (MCP). She wants people comparing clients to see that, and she has also spotted an outdated entry for another client.

The place for both is the MCP Extension Support Matrix in the Model Context Protocol docs, a table showing which MCP clients support each official extension. The community maintains it, so additions and corrections come from people like Priya. She submits a pull request to the modelcontextprotocol/modelcontextprotocol GitHub repository (https://github.com/modelcontextprotocol/modelcontextprotocol/pulls). For someone building a client, that pull request is the last step, after reviewing the extension specification, declaring support and implementing the extension's protocol requirements.